An analytics engineer at a pet supplies company has been asked to look over an integration that the growth team wants to add to Claude. His habit is to write down every action a connector exposes before he forms an opinion, so he needs the exact names.

The integration is the Triple Whale plugin, which connects Claude to Triple Whale so that users can ask about their business across every channel in plain language. Its page in the Claude marketplace on claude.com lists ten tools:

```
explain-metric-change
find-sql-examples
get-available-tables
get-date-range
get-shop-info
get-summary-kpis
get-table-schemas
pixel-attribution
run-sql
search-knowledge-base
```

Five of the names begin with `get-`, and two mention SQL: `find-sql-examples` and `run-sql`. The remaining three are `explain-metric-change`, `pixel-attribution` and `search-knowledge-base`. He copies all ten into his review notes and adds the listing's statement that users can get answers without writing SQL themselves.